**When a token refresh can end a customer's connection**

A refresh normally renews a customer's access token, but in one Linked billing situation it ends the connection between the customer's Claude organization and the app. That case is a premature archive of the earlier default workspace: once a new default workspace is chosen, refreshing an affected customer ends their connection, and until then the refresh fails with `invalid_grant`. Halt those refreshes immediately. Customers who have no refresh token lose use of their access token within a few minutes, yet remain linked after the new choice. Claude Platform OAuth, which includes this feature, is in beta.